A bootcamp student who prefers the mouse once clicked a command in the suggestion menu and saw it run before he could add anything. He is also unsure whether a setting he picks will stick for tomorrow's sessions.

Claude Code 2.1.162 changed the first behavior. Clicking a slash command in the autocomplete menu fills it into the prompt instead of running it immediately, and he presses Enter to run it. For his second doubt, the `/effort` command in that version confirms when the chosen level will persist as the default for new sessions.

That release also moved the Remote Control indicator. It showed Remote Control as a persistent footer pill, with a link to the session, instead of a startup message.